**Design note: a chat bridge on Claude Managed Agents**

A chat bridge relays a person's messages into a Managed Agents session and relays the agent's events back. People often type several short messages in a row, change their minds, and sit on unreliable networks. Three design choices follow.

*Forward messages immediately.* The server queues user events and processes them in order, so the bridge needs no local hold while a response is pending. In this TypeScript sketch, `openStream` and `sendMessage` are the bridge's own helpers for opening the Server-Sent Events (SSE) stream and sending a `user.message`:

```ts
const stream = await openStream(sessionId);
await sendMessage(sessionId, "Summarize the README");
await sendMessage(sessionId, "Actually also check the CONTRIBUTING guide");
await sendMessage(sessionId, "And compare the two");
```

Reading that stream shows the agent answering all three messages as a coherent turn.

*Map cancel words to an interrupt.* An ordinary message waits behind earlier ones. A `user.interrupt` event goes ahead of every pending user message and forces the session into `idle`, which suits "stop", "nevermind" and "cancel". The exception is a session paused at its budget, where the interrupt is accepted and ignored.

*Plan for dropped connections.* The stream replays nothing, so events emitted while the bridge was disconnected never arrive on the new connection. On each connect, the bridge opens the stream, then fetches event history with `GET /v1/sessions/{id}/events`, handles history before live events, and drops duplicates by event ID.